**Q: Our chats stay open for days. What happens to them when we deploy a token-trimming change to `system` or `tools` on the Claude API?**

A: A conversation already in flight pays for it. Its prompt cache restarts, and on Claude models that run the preserved-thinking check (which compares the conversation as sent; Anthropic's Preserved thinking page lists the models), the thinking blocks in its history become invalid. Where your harness can do it, apply such changes to new conversations only. Where it can't, account for that cost before you ship. One form of deferral stays valid: tools declared up front with `defer_loading`, whose definitions load through tool search only when needed.